**Reading the control run's output**

The control run of `egress-check.sh` executes outside the runner egress rule, so its output reads differently from a normal test. The script belongs to the setup of Claude Code's self-hosted Agent Proxy (public beta). In this run, lines that end in `connects` or `answers` print `FAIL`, and that result is expected, because the rule isn't blocking those paths. A line that ends in `is blocked` is the one to look at: fix the address the script uses for it, or ignore the line if your network lacks that path.